**Q: AWS took my bucket without complaint, so the configuration must be valid for Enterprise Frontier Safeguards on Amazon Bedrock. Yet nothing is being delivered to it. What could be wrong?**

Acceptance by AWS does not prove that deliveries will work. Two settings pass that stage and then cause deliveries to fail, so look for them first:

- An Object Lock default retention on the bucket
- A bucket policy that denies uploads without an encryption header

Neither may be set on the S3 bucket that stores retained prompts and responses for Enterprise Frontier Safeguards (EFS). The rule is the same whether your platform or your end customer holds the bucket and KMS key, so if the customer built the bucket, ask them to check for both settings.